Admin privileges on the Zoom account, plus the scopes `user:write:admin` and `meeting:write:admin`, have to be in place before an integration creates a Zoom user and schedules a meeting for that person. The integration also needs a Zoom app, for which Server-to-Server OAuth is recommended and OAuth is the alternative. These requirements are those given by the Zoom plugin for Claude (anthropics/knowledge-work-plugins) in its guide "User and Meeting Creation Chain".